Approve Spend Limit Increase Request is a beta organization endpoint of the Claude API. It is called with `POST /v1/organizations/spend_limit_increase_requests/{spend_limit_increase_request_id}/approve` and approves a spend limit increase request that is still pending. The path parameter `spend_limit_increase_request_id` is a string holding the ID of the request to approve.

```bash
curl https://api.anthropic.com/v1/organizations/spend_limit_increase_requests/$SPEND_LIMIT_INCREASE_REQUEST_ID/approve \
    -H 'Content-Type: application/json' \
    -H 'anthropic-version: 2026-10-21' \
    -H "Authorization: Bearer $ANTHROPIC_API_KEY" \
    -d '{
          "amount": "50000",
          "period": "monthly"
        }'
```